**Frequently asked questions: streaming Claude API output with the Anthropic Python SDK**

*What should I call first if I want text to appear while Claude is writing it?*

Call `client.messages.stream(...)`, the recommended streaming helper in the Python SDK. Open it in a `with` block and loop over `text_stream`, which hands you the reply piece by piece. In this example, `client` is a synchronous SDK client that already exists:

```python
with client.messages.stream(
    model="claude-opus-5-6",
    max_tokens=64000,
    messages=[{"role": "user", "content": "Write a story"}]
) as stream:
    for text in stream.text_stream:
        print(text, end="", flush=True)
```

*Must I join the pieces myself to get the whole message?*

Not with the helper. It accumulates state while the stream runs, and `get_final_message()` gives you the accumulated message.

*I have seen `stream=True` in other code. Is it the same thing?*

No, it is the low-level form. When `client.messages.create()` receives `stream=True`, it returns an iterator over the raw events:

```python
for event in client.messages.create(
    model="claude-opus-5-6",
    max_tokens=64000,
    messages=[{"role": "user", "content": "Write a story"}],
    stream=True,
):
    print(event.type)
```

Nothing builds a final message for you in this form.

*When is the low-level form worth using?*

Pick it when the raw events are all you need and you want lower memory use. A program that handles each event once and then drops it fits that description. A program that needs the finished message afterwards is better served by `messages.stream()`, since with `messages.create(stream=True)` the accumulation would be your own job.